One file keeps growing in the repository of a terminal assistant for database administrators. It holds hand-written functions that reshape whatever a Model Context Protocol (MCP) server returns into objects that Claude requests accept: one for tools, one for prompts, one for resources.

The Anthropic TypeScript SDK ships this translation layer. Its MCP helpers convert MCP types to Claude API types, cutting the boilerplate around all three kinds of object. They are imported from a beta path:

```typescript
import {
  mcpTools,
  mcpMessages,
  mcpResourceToContent,
  mcpResourceToFile
} from "@anthropic-ai/sdk/helpers/beta/mcp";
```

`mcpTools(tools, mcpClient)` produces the `tools` value for `anthropic.beta.messages.toolRunner()`. `mcpMessages(messages)` turns an MCP prompt's messages into the `messages` of a request. `mcpResourceToContent(resource)` yields an entry for a message's `content` array, and `mcpResourceToFile(fileResource)` yields the `file` for `anthropic.files.upload()`. If the MCP servers were remote, reachable by URL and needed only for tools, the Claude API's `mcp_servers` parameter would fit instead.